Which settings can stay as they are when an OpenAI SDK app is switched over to test Claude? Under Anthropic's OpenAI SDK compatibility layer, an output cap works in either spelling, `max_completion_tokens` or `max_tokens`, and streamed responses keep working through `stream` and `stream_options`. Stop sequences function as long as they are not whitespace, which is the condition on `stop`. One request field always has to change: a Claude model name such as `claude-sonnet-5-6` goes in `model`.